**Omitting `permissionMode` in the TypeScript Agent SDK**

`permissionMode` selects a session's permission mode in the Claude Agent SDK for TypeScript, and its omitted behavior changed twice. Version 0.3.286 left the choice to Claude Code: a `defaultMode` from settings applied, and on third-party providers or with telemetry off the session started in auto mode like `claude -p`, so manual approvals required `permissionMode: 'default'`. Version 0.3.302 changed an omitted value to start in `default` mode on third-party providers, with telemetry off or on a fresh install. Keeping auto mode there takes an explicit option:

```ts
permissionMode: 'auto'
```